**Slightly wrong tool or parameter name from Claude Sonnet 5.5: how should my tool-execution code respond?**

You have two options. The first is to be lenient: if the match is unambiguous, accept the call and run it, even though the letter case is off. A call to `bash` when only `Bash` is declared fits this case.

The second is to let Claude Sonnet 5.5 fix it. Return a `tool_result`, the block that carries a tool's outcome back to the model, with `is_error: true`, and state the exact expected name in it, for example that the tool is named `Bash`. The model usually corrects the call on its next turn. Either approach is better than ending the task with a fatal error.